**Q: I thought the "restricted by your organization's settings" notice only shows at launch. It popped up halfway through my Claude Code session. How?**

It can appear at either time. At startup, Claude Code shows the substitution notice when the `--model` flag, the `ANTHROPIC_MODEL` environment variable, or the `model` setting names a model your organization restricts. Mid-session, it can appear after an admin disables the model your session is running on in the claude.ai admin console.

The notice names the replacement model:

```text
Model "claude-opus-4-8" is restricted by your organization's settings. Using claude-sonnet-4-6 instead.
```

To choose a different allowed model, run `/model`.